Enterprise Frontier Safeguards, on which Uber worked with Anthropic's team, balance two needs, according to Uber's Chief Information Security Officer, Philip Martin. Anthropic wants to prevent misuse of its frontier models, while Uber needs to protect its customer data, trade secrets and other proprietary information. In an interview Anthropic published on October 13, 2026, Martin described the result this way: "the safeguards are in place, but our data is not accessible to Anthropic without our permission."